**Q: Choosing between Claude Fable 5.2 and Claude Opus 5.6. Does either one let me change effort partway through a chat on more platforms?**

No, their coverage is identical, so platform reach won't settle the choice. The feature is per-message effort, a Messages API beta enabled by `mid-conversation-output-config-2026-07-01`, where a `system` message sets the level for later turns. Both models support it on:

- the Claude API
- Claude Models on Google Cloud, Anthropic managed and Google managed
- Microsoft Foundry (hosted on Anthropic)
- Amazon Bedrock (`bedrock-runtime`), with the beta value in the body's `anthropic_beta` array
- Claude Platform on AWS

They share the same two gaps. The other Amazon Bedrock offering lists only Claude Fable 5.1, Claude Mythos 5.1 and Claude Opus 5.5, and Microsoft Foundry (hosted on Azure) lists neither Claude Fable 5.2 nor Claude Opus 5.6.